A support engineer at an accounting software vendor gets a ticket saying that an agent session is missing something that used to be attached to it. He needs to know whether it was taken off and which item it was. The activity type to look for in the Claude API's compliance activity feed is `platform_agent_session_resource_deleted`, which means that a resource attached to an agent session was removed.

```
GET /v1/compliance/activities?activity_types[]=platform_agent_session_resource_deleted
```

Every result gives the removed resource's `resource_id`, such as "resource_01HX...", and the `session_id` of the session it belonged to, such as "session_01HX...". He scans for the session from the ticket and notes the resource. The similarly named `platform_agent_session_deleted` is a different event: it records that the agent session itself was deleted from the API platform.